Yuki, a freelance DevOps consultant, has a client who wants one particular GitHub repository to sign in to Google Cloud for its security scans. She needs the trust settings that tie the sign-in to that repository.

The Claude Security Plugin's GitHub Action signs in through a Workload Identity Pool with a GitHub provider. Its issuer is `https://token.actions.githubusercontent.com`, and its mapping is:

```text
google.subject=assertion.sub,attribute.repository_id=assertion.repository_id
```

The provider's attribute condition tests `assertion.repository_id` against `<repo-id>`, the repository's numeric ID. That is the second number printed by `gh api repos/OWNER/REPO --jq '.owner.id, .id'`.

Yuki then creates a service account and, on it, grants `roles/iam.workloadIdentityUser` to the pool's principal set for that same ID:

```text
principalSet://iam.googleapis.com/projects/PROJECT_NUMBER/locations/global/workloadIdentityPools/POOL/attribute.repository_id/<repo-id>
```

She fills in `PROJECT_NUMBER` and `POOL` with the client's values. Both the condition and the grant now refer to the repository by ID.